**`span.outcome_evaluation_start` event (Claude Managed Agents, beta)**

`span.outcome_evaluation_start` marks the beginning of an outcome evaluation cycle in the Claude API's Managed Agents beta. Its `outcome_id` is the `outc_` ID of the outcome being evaluated. Its `iteration` is the revision cycle, counted from zero: 0 is the first evaluation, 1 is the re-evaluation after the first revision, and so on. The ID below is a placeholder.

```json
{
  "type": "span.outcome_evaluation_start",
  "iteration": 0,
  "outcome_id": "outc_..."
}
```